`limit.source.type` in Anthropic's Python SDK reads `workspace` for an overridden limit and `organization` for an inherited one. It is found on each item of `entry.limits` when listing a workspace through Claude's Rate Limits API with Admin API credentials. The loop fetches further pages automatically.

```python
client = anthropic.Anthropic()

rate_limits = client.organization.workspaces.rate_limits.list(
    "wrkspc_01JwQvzr7rXLA5AGx3HKfFUJ",
    include_inherited=True,
)

for entry in rate_limits:
    models = f" ({', '.join(entry.models)})" if entry.models else ""
    print(f"{entry.group.type}{models}")
    for limit in entry.limits:
        print(f"  {limit.type}: {limit.value} ({limit.source.type})")
```

The `if entry.models` check is there because `models` can be null, as on the `batch` group.